**I always assumed AI labs only care about big enterprise customers. Has anyone at Anthropic explained why it bothers with small businesses?**

Yes. Lina Ochman, Anthropic's Head of U.S. SMB, addressed this in her September 10, 2026 article "What 1,000 small business owners taught us about AI." She wrote that most AI tools and training are built for large companies and venture-backed startups, while small businesses, which generate 44% of U.S. GDP and employ close to half the private-sector workforce, have largely been left to figure it out alone. Ochman said that because Anthropic is a public benefit corporation, part of its job is leveling the playing field for AI, which here means helping frontier AI reach small businesses and entrepreneurs on the same timeline it reaches the Fortune 500.